`x-should-retry` and `retry-after` are the two response headers that steer retries in the Anthropic TypeScript SDK. The first answers whether to retry: if a response includes it, with the value `true` or `false`, the SDK obeys it rather than the status code. The second answers how long to pause: the SDK waits for the time it states before the next attempt. Otherwise the pause is a short exponential backoff.